**How to check server certificate renewal on a Helm install of the Claude Enterprise MCP tunnel stack**

These steps apply to MCP tunnel installs that use the setup token option or the "Your own CA" option. Under those options, a daily renewal signs a fresh server certificate with the install's certificate authority (CA) once 30 days or less remain. No token or API call is involved, and the install's proxy does not have to restart. Repeat the check for every install of the stack.

1. **Confirm the install name.** Helm maintenance commands assume `values.yaml` and the name `mcp-tunnel`. If your install has a different name, put it wherever `mcp-tunnel` appears. Argo CD users follow the Helm instructions wherever Argo CD has none of its own.

2. **Alert on the renewal job.** The `mcp-tunnel-cert-renew` CronJob performs the renewal. Set up an alert for its failed Jobs.

3. **Read the current expiry date.**

```bash
kubectl -n mcp-tunnel get secret mcp-tunnel -o jsonpath='{.data.tls\.crt}' | base64 -d |
  openssl x509 -noout -enddate
```

The command takes the `tls.crt` field from the `mcp-tunnel` Secret, decodes it, and prints the certificate's end date.

4. **Interpret the result.** Working renewal keeps the date roughly 30 days away or further. A date that is nearer, or already behind you, points to a renewal failure; follow the troubleshooting entry "The server certificate expired or didn't renew".

5. **Schedule a second look.** A distant date is not evidence that renewal works. If the command prints a date 70 days out, note it and run the command again when that date is under 30 days away.